The Messages API default for the effort parameter, which controls how many tokens Claude spends on a response, is set per model. Claude Opus 5.6, Claude Opus 5.5, Claude Sonnet 5.6 and Claude Haiku 5.5 use `medium` when a request carries no `output_config.effort`. Every other model that supports effort uses `high`. Writing the model's own default into the request changes nothing, because the behavior is exactly what you get by omitting the parameter.